**Five measurements grow together, two don't**

When a Claude button gets larger, its height, padding, corner radius, logo and logo-to-label gap all grow in step. They are expressed as `calc(Nem / 14)`, with N being the size in pixels when the text is 14 pixels:

```css
min-height: calc(40em / 14);
border: 1px solid var(--claude-button-border);
```

The border remains 1 pixel, and the focus outline doesn't scale either. In the CSS for this Claude Platform OAuth (beta) button, the size in `font: 500 0.875rem/1.4286 ...` is left alone, and the change is made on `font-size: 0.875rem`.